**I own the Orla space, so even if Claude can't change a transaction's amount through the connector, surely I can edit it myself?**

You can't. In Orla, three things about a transaction are never editable by anyone: its amount, its date and its account. That rule covers the owner as much as it covers Claude working through the Orla connector. Orla gives its reasoning in a few words: "an amount is what actually moved." What the connector can correct on an existing transaction is the category, the payee or the note.